Input token counts in multi-turn conversations rise when moving from Claude Haiku 4.5 to Claude Haiku 5.5, by more than the tokenizer change (approximately 30 percent more tokens for the same text) explains. The extra comes from retained thinking: Claude Haiku 4.5 held on to the most recent turn's blocks only, whereas Claude Haiku 5.5 leaves all earlier assistant turns' blocks in context as input. The feature that drops older blocks is thinking block clearing.